A data engineer opens a freshly downloaded CMS file listing which extra procedure codes belong with which main procedure codes, and finds it has no commas to split on.

That is expected. In the fraud-detection skill of Anthropic's anthropics/healthcare repository, this data becomes the `aoc` table, which holds pairs of add-on codes and their primary codes and feeds detector D3. CMS publishes it quarterly as a zip whose name ends in an effective date:

```
cms.gov/files/zip/add-code-edits-medicare-effective-MMDDYYYY.zip
```

Two things follow for the engineer. The URL is date-suffixed, so the `MMDDYYYY` part depends on the release being fetched. And the content is in fixed-width format, where fields are separated by position rather than delimiters, so it needs preprocessing before it can be loaded as a table.